Priya leads engineering at a company that sells booking software to hotels. Her team already builds and ships through CloudBees Unify, and she wants the AI agents her developers use to work with that platform directly, without anyone copying screens into a chat.

The Claude marketplace lists a connector for this, the CloudBees Unify MCP Server. Its listing describes it in one line: "Connect AI agents to CloudBees Unify: feature flags, CI/CD, release orchestration, and security." Those four areas cover the switches that turn features on or off, the automated pipelines that build and deliver code, the coordination of releases, and security.

To get it, Priya opens the listing at claude.com/marketplace/plugins/cloudbees-unify-mcp-server and follows the Add to Claude link, which opens in a new tab.